Lena is adding three small steps around the Claude calls in a public library's book recommender. She wonders whether the third step must be written differently, because nothing follows it and something has to put the request on the network.

It needs no special form. In the Anthropic SDK these steps are middleware, and each can be written as a function whose parameters include the outgoing request and the next handler. The next handler is the next middleware in the chain. For the last middleware, the next handler sends the request with the HTTP client. In Python all three can share this shape:

```python
from typing import Any

from anthropic import APIRequest, APIResponse, CallNext


def pass_along(request: APIRequest, call_next: CallNext) -> APIResponse[Any]:
    return call_next(request)
```

Here `request` is the outgoing request and `call_next` is the next handler, whichever position the function holds.